A workspace's or channel's own page in Claude Tag admin settings can add a GitHub repository directly. Open the page from the **Channels** tab. Under **Claude's access**, click **Add**, select **Repository**, pick the repository on the **Repositories** tab, and click **Add**. The repositories offered are those that the installations of the Claude GitHub App, Claude's own GitHub identity, reach.